Certain GitLab CLI configuration commands have to be run outside Claude Code's Bash sandbox, because inside it they end in a read-only failure. This behavior dates from November 12, 2026, when Claude Code 2.1.323 was released. Two forms were affected: `glab config edit --local`, and `glab config set` when neither the `--global` flag nor the `--host` flag is present.